Tax season will multiply traffic to a bookkeeping app that has Claude categorize receipts. Its developer, who reaches Claude through a Google Cloud project, wants to know which company sets the ceiling on how fast the app can send requests.

Those ceilings are rate limits, and the party that manages them depends on the offering. Anthropic manages rate limits for Claude Models on Google Cloud (Anthropic managed), where Anthropic operates the Claude API. Google Cloud manages rate limits for Claude Models on Google Cloud (Google managed), where Google operates Claude models as part of Agent Platform.

The bill doesn't settle the question, since both offerings are charged on the Google Cloud bill. The request host does: traffic to `claude.googleapis.com` falls under Anthropic's limits, and traffic to an Agent Platform host such as `aiplatform.googleapis.com` falls under Google Cloud's.